**I'm a 2L who just joined our housing clinic, and my case notes have some holes in them. When I use the Claude clinic plugin to draft an eviction answer, does it fill the gaps with something reasonable? And can I rely on the law it states?**

It won't fill the gaps, and you shouldn't rely on the law unchecked. The `/legal-clinic:draft` skill in Anthropic's claude-for-legal repository tells Claude to work from your clinic's practice-area template and fill in what the case facts support. Anything else stays as an explicit placeholder; the instruction is to "never fill with plausible-sounding invention." Each legal assertion in the draft is to be marked as a hypothesis that you, the student, verify. The draft does not guarantee it as a conclusion.